When one Claude skill has to cover several frameworks, options or variations, its author must decide what stays in the main file. The answer is the core workflow plus selection guidance, and nothing variant-specific. Patterns, examples and configuration tied to a single variant are placed in reference files of their own, outside SKILL.md. This division is labeled the key principle of the progressive disclosure patterns in skill-creator, a guide to writing skills in the financial-analysis plugin of the anthropics/financial-services GitHub repository.